GitHub and common package sites can be allowed with a single token in Claude Desktop's `allowedEgressHosts` list, starting with v20.3155.1 (2026-12-24); older versions pass over it. Placement matters: as a plain list entry, the token has the side effect of restricting the built-in browser to the list's sites. The recommended place is the `host` of an object entry, which also carries a `surfaces` or `tools` limit. The token is `$packageManagers`.